`content`, inside the text rubric of a Claude Managed Agents outcome (the `user.define_outcome` event), is an ordinary string. Markdown works, as in this Python starter for a competitor-pricing report, whose criteria are meant to be tuned to the job. It is passed as `{"type": "text", "content": STARTER_RUBRIC}`.

```python
STARTER_RUBRIC = """# Report rubric - starter, tune the criteria
- Output is a single `report.md` in /mnt/session/outputs/
- Every claim cites a source URL
- Includes a summary table with one row per competitor
- Prices are current as of the run date and each row says where it was read from
- No placeholder text, TODOs, or empty sections remain
"""
```